**Opening attachments, recovering cut text and filtering plugins**

Three everyday tasks got shortcuts in Claude Code on December 19, 2025, with version 2.0.73. To view an attached image in the default viewer, a user could click its `[Image #N]` link. To step through earlier cut text (the kill ring history) after pasting with a ctrl-y yank, the key was alt-y, called yank-pop. To narrow plugins by marketplace, description or name, typing on the plugin discover screen filtered the list.